**What does the commercial-legal plugin in claude-for-legal actually cover?**

The Commercial Counsel plugin, named `commercial-legal` in Anthropic's claude-for-legal GitHub repository, handles in-house commercial contracts work. Its workflows are vendor agreement review, NDA triage, SaaS subscription review, renewal tracking, escalation routing and summaries written for business stakeholders.

All of these workflows are built around a team practice profile. A cold-start interview, which is the plugin's first-run setup conversation, writes that profile. As a result, the plugin learns the team's own playbook, meaning its positions on contract terms, and does not apply a generic one.